To have Claude work with project and task data held in Zoho Projects, a user can add a plugin that exposes that data and the related task operations as MCP (Model Context Protocol) tools. Through these callable operations, Claude can, for example, fetch a project's details or create a task. The plugin appears in the Claude marketplace under the name Zoho Projects, with an "Add to Claude" link and the tagline "Zoho Projects MCP for Task & Project Automation".